**Q: Who gets counted in the safety tables of a protocol written with the clinical-trial-protocol skill? And what about people missing data for one particular endpoint?**

Safety tables draw on the Safety population. Anthropic's clinical-trial-protocol skill (anthropics/life-sciences) defines it as all participants who received at least one dose, or a partial dose, of study intervention. Participants randomized but never dosed are excluded. The analysis is as-treated, meaning each person is counted under the treatment actually received, and this is the primary population for all safety analyses.

For endpoint-specific data there is an optional Evaluable population, included if applicable. It covers participants with valid baseline and post-baseline measurements for a specific endpoint, and it is used for sensitivity analysis of that endpoint.